**Schema for `usage.iterations` entries?**

*Designing a log table for advisor tool responses. Which columns?*

Five fields appear on every entry, and one more appears on advisor entries. In Messages API responses that use the advisor tool (beta), each item of `usage.iterations[]` reports `type`, `input_tokens`, `cache_read_input_tokens`, `cache_creation_input_tokens` and `output_tokens`. An entry typed `advisor_message`, which records a call to the advisor model, also names that model in a `model` field:

```json
{
  "type": "advisor_message",
  "model": "claude-opus-5-6",
  "input_tokens": 823,
  "cache_read_input_tokens": 0,
  "cache_creation_input_tokens": 0,
  "output_tokens": 1612
}
```

Entries typed `message` record iterations of the executor, the model carrying out the task. They are billed at the executor's rates, while `advisor_message` entries are billed at the advisor's.